**REVIEW.md: Important findings, nits and exclusions**

The sample REVIEW.md in Anthropic's AI-native SDLC playbook (August 21, 2026) is a policy for Claude's pull request reviews, and it sets severity and volume rules. "Important" is kept for serious findings, while style and naming count as nits, meaning minor remarks. It also limits how many nits appear and names what the review leaves alone:

```markdown
## What Important means here
Reserve Important for findings that would break behavior, leak data
or breach a policy. Style and naming are nits.

## Cap the nits
Report at most five nits per review; summarize the rest as a count.

## Do not report
Generated files under src/gen/ and anything CI already enforces.
```